`/trace` is a command of RPG Maker Helper, a read-only Claude marketplace plugin by oasis-b for RPG Maker MV and MZ projects. It traces a switch, variable, item or quest through the whole RPG Maker game, and it finds why something does not happen.

```
/trace
```